**Timeline: one evaluation batch, from submission to scoring**

This log follows an illustrative evaluation run on the Message Batches API, the Claude API feature that processes many Messages requests asynchronously. The requests used Resumable Messages, in which a turn can pause and be continued later with a resumption token.

**14:00.** The batch is created. Its `processing_status` field reads `in_progress`, the value that every new batch starts with.

**14:01.** A watcher written with the Anthropic Python SDK starts checking once a minute:

```python
import time

import anthropic

client = anthropic.Anthropic()

MESSAGE_BATCH_ID = "msgbatch_01HkcTjaV5uDC8jWR4ZsDV8d"

while True:
    message_batch = client.messages.batches.retrieve(MESSAGE_BATCH_ID)
    if message_batch.processing_status == "ended":
        break
    time.sleep(60)
```

Each pass fetches a fresh copy of the batch, leaves the loop on `ended`, and otherwise sleeps for 60 seconds.

**14:38.** The status comes back as `ended`. All requests have finished processing, which means the results can now be read.

**14:39.** Before any scoring, the job scans the `succeeded` results for paused turns. With Resumable Messages, `succeeded` can describe a turn that only paused, and the token needed to resume it can expire soon after the batch ends. The job resumes those turns right away instead of leaving them for the next morning.

**14:50.** Scoring begins. The first result in the file belongs to `case-0412`, although `case-0001` was submitted first. That is expected, since batch results can come back in any order. The scorer looks up each expected answer by the result's `custom_id`, the unique identifier assigned to each request at creation, and ignores line position.